Imagine a colleague who wants to test a shorter prompt to make a Claude API application respond sooner. The idea gets tried as asked, with the current setup and the changed one timed in the same run on the same tasks. It may turn out that most of the wait lies in a part of the task that prompt length doesn't affect. Saying so is not enough to settle the matter. The way to show that the time is somewhere the proposed latency change can't reach is a measured number.